Turning an investigation log into a privileged investigation memo is one of the in-house employment law workflows that Anthropic's claude-for-legal repository on GitHub covers. The first version of the memo is drafted from the log, and when new data arrives the existing draft is brought up to date. Both tasks belong to a single skill in the Employment Counsel plugin (`employment-legal`), named `/employment-legal:investigation-memo`.